**One cluster for evidence, decisions and audit trail**

Retrieval evidence, review decisions and an append-only audit trail can all live in a single MongoDB Atlas cluster. The Claude Cookbook shows this with an agent that examines flagged transactions, backs every recommendation with signals fetched from MongoDB, and stops for a person when a case is risky. The signals arrive through custom tools that the developer's own application runs, known there as Path A. This design is the human-in-the-loop fraud-review agent built on Claude Managed Agents.